# How to use skills from a sibling directory in Claude Code

This procedure brings skills (folders with a `SKILL.md` file, run as `/name`) from outside your project into a Claude Code session. The example uses a neighboring directory, `../cli`.

**1. Add the directory.** Pass `--add-dir ../cli` when you launch Claude Code, or run `/add-dir` with the path during a session. Claude Code then loads three folders from it: `.claude/skills/`, `.claude/commands/` and `.claude/agents/`.

**2. Check that nothing blocks the load.** It relies on the `project` setting source, which is enabled by default. Bare mode, `--safe-mode` and a `strictPluginOnlyCustomization` policy each narrow what loads.

**3. Find the right name.** When a skill folder in the added directory has the same name as an enterprise, personal or project skill, the added one receives a prefix. With `verify` in both places:

```text
/verify       runs your project's skill
/cli:verify   runs the skill from ../cli
```

The general form is `/<prefix>:<skill-name>`, and the `/` menu displays the skill under that name. Prefixed names need Claude Code v2.1.309 or later.

**4. Order multiple directories deliberately.** If two added directories outside the project each supply a skill with the same name, the plain `/name` goes to whichever directory you added first, counted in `--add-dir` or `/add-dir` order. The later one is reachable through its prefixed name.

**5. Know when to restart.** For a directory passed with `--add-dir` at launch, Claude Code watches `.claude/skills/`. The added directory's `.claude/commands/` and `.claude/agents/` aren't watched, so an edit to a command file or agent file there requires restarting the session.